**Division of labor: what the server does and what the client does in Claude's threshold compaction**

Threshold compaction is a beta feature of Claude Platform that summarizes a conversation's older context at a token threshold. Sorting its work by owner shows how little falls to the application.

**Work the API owns.** All of the summarizing happens on the server, inside an ordinary Messages API request, with no extra summarization call from the client. Within that request the API first detects that input tokens have reached the trigger threshold. Next it generates a summary of the current conversation, then it places the summary in a new `compaction` block, and finally it continues the response on the compacted context. The API has one more job on the following request: it discards every content block that precedes the `compaction` block.

**Work the client owns.** The application opts in with a `compact_20260112` edit in `context_management.edits` and the `compact-2026-01-12` beta header. After that, it appends each response to its messages, `compaction` block included. Trimming old turns is not on the client's list.

**How the result moves between them.** Server-side compaction results are returned and round-tripped statelessly through the API response: the summary reaches the client in a response and returns to the server in the next request's messages. The feature is eligible for zero data retention (ZDR), although Covered Models are subject to restrictions.

**Where the split changes.** In Managed Agents, even the opt-in step disappears. Compaction is always on for those sessions and compacts the session's conversation history to fit the context window.